**Q: Corporate proxy plus Claude Code Bash sandbox. How?**

Set the `HTTPS_PROXY` or `HTTP_PROXY` environment variable to your proxy's address, written as an `http://` or `https://` URL. For example:

```bash
export HTTPS_PROXY=http://proxy.example.com:8080
```

Claude Code's Bash sandbox has its own component, the sandbox network proxy, which filters the hosts that sandboxed shell commands can reach. With the variable set, that proxy first compares each host with your allowed and denied domains. Traffic that passes the check is then forwarded through your corporate proxy, so your domain rules still apply when a corporate proxy is in the path.